**Can a scheduled task eat into my plan limits even if I'm not touching the Claude Code session?**

It can. A session-scoped scheduled task fires on its interval while the session sits idle, and each time it fires, Claude reads your full context.

The cost of a firing therefore includes the whole conversation and not only the task itself. In a session that has been open for hours, those repeated full reads are one of the usual reasons usage climbs well beyond what your own activity would suggest.